**Questions and answers: a web fetch definition inside a compaction block**

A developer using the beta Messages API (`POST /v1/messages`) with the compact-2026-09-04 beta finds this entry in the `tool_changes` array of a `compaction` block, the summary that stands in for earlier messages:

```json
{
  "type": "tool_addition",
  "tool": {
    "type": "tool_definition",
    "definition": {
      "type": "web_fetch_20250910",
      "name": "web_fetch",
      "allowed_domains": ["example.com"],
      "citations": {"enabled": true},
      "allowed_callers": ["code_execution_20260521"]
    }
  }
}
```

**Which object is the definition?** It is a `BetaWebFetchTool20250910`, recognizable by `type: "web_fetch_20250910"` and `name: "web_fetch"`. Beyond the three optional fields shown, the object also defines `blocked_domains`, `cache_control`, `defer_loading`, `max_content_tokens`, `max_uses`, `strict` and `url_sources`. A definition reported in `tool_changes` omits `cache_control`.

**What else could `allowed_callers` hold?** The array accepts four values: `"direct"`, `"code_execution_20250825"`, `"code_execution_20260120"` and `"code_execution_20260521"`. The `bash_20241022` definition takes the same set.

**Is web fetch the only tool that can be defined here?** No. `definition` has the type `BetaResponseToolUnion`, which covers custom tools as well as web search, web fetch, bash, text editor, memory, code execution, computer use, computer toolset, browser toolset, advisor, BM25 and regex tool search, MCP toolset and wait tool definitions.

**Would a withdrawal of this tool repeat the full definition?** It would not. A `tool_removal` entry identifies its tool by reference only, as a `tool_reference`, an `mcp_tool_reference` or an `mcp_toolset_reference`. Carrying a `tool_definition` by value is possible only on a `tool_addition`.

**Should the entry be edited before the next request?** Send it back unchanged with its block.